Marta is writing a terminal script that chats with Claude through the Anthropic Python SDK. Her first attempt uses a bare `print(text)` for each piece of a streamed reply, and the output shows up as a column of fragments, one per line.

Two extra arguments to `print` fix the display of streamed Messages API text:

```python
with client.messages.stream(
    model="claude-opus-5-5",
    max_tokens=1024,
    messages=[{"role": "user", "content": question}],
) as stream:
    for text in stream.text_stream:
        print(text, end="", flush=True)
```

Here `client` is an `anthropic.Anthropic()` client and `question` holds the user's question. The argument `end=""` drops the newline that would follow each piece, so the pieces join into one reply. The argument `flush=True` puts the words on screen right away. If Marta later moves the code into an app, she can swap `print` for whatever call puts text on her user's screen.